**Release status of the Claude Ship agents**

Claude Ship groups three agents for GitHub pull requests, and they do not share one release stage. Code Review, which posts findings as inline comments ranked by severity, is generally available. PR Steward, which pushes commits that fix failing checks, merge conflicts, and review comments, is in public beta. Claude Approvals, the check that reports who still has to approve a pull request, is also in public beta. All three are offered to Team and Enterprise organizations.